A genealogy-research site gives every agent session its own fresh container. While drafting the deployment file, the developer adds host volumes for the folders where the agent saves family-tree findings, expecting them to be lost otherwise when the container goes away.

Those volumes can be left out. The findings go into memory stores, a part of Claude Managed Agents (beta on the Claude API), and the store holds the lasting copy of every memory. In a self-hosted environment, the worker process downloads each store into the sandbox and syncs the agent's changes back to it. Bind-mounting the memory directories to the host is therefore unnecessary.

What this arrangement, called the sandbox-per-session pattern, does require is a writable `/mnt/memory` in the sandbox image. The developer builds that parent directory into the image and creates no store directories inside it, because the worker fails a work item if one already exists.